**Decision guide: matching a service team's need to a Serval capability**

Serval is a Claude-powered service management platform. Its Claude Marketplace listing says that it automates employee requests, onboarding and offboarding, just-in-time access, and more. The cases below map common starting points to the capabilities that Serval claims.

**If the team wants to move off its current ITSM (IT service management) system,** Serval offers itself as a replacement. Five kinds of record can be managed in Serval directly: requests, incidents, problems, changes, and assets.

**If the team wants to keep its current system,** Serval can extend it instead. The listing describes a bi-directional sync with the existing system, meaning that the sync runs both ways.

**If the workload centers on people joining, leaving, or needing access,** the relevant capability is access and employee lifecycle automation. Serval runs just-in-time access, onboarding, and offboarding through workflows that it characterizes with two words, "deterministic" and "auditable."

**If the goal is to catch trouble before anyone files a ticket,** look at Serval's background agents. They search out issues in the customer's environment, trace each to its root cause, and draft remediations. Serval presents this under the heading "Fix problems before they become tickets."

Only the first two cases are alternatives to each other, since the listing frames them as a choice between replacing and extending. The lifecycle workflows and the background agents appear as separate capabilities alongside that choice.